When a Claude API user profile comes back with a top-level `external_id` and without `external_user_details`, the response follows a legacy shape. That `external_id` is the value otherwise found at `external_user_details.reference_id`, the platform's reference for its customer. Two beta headers produce this shape: `user-profiles-2026-03-24` and `user-profiles-2026-08-18`. If the response also includes `external_user_onboarded_at`, which stands in for `onboarded_at` (when the customer opened its account with the platform), the header in use is the later one, `user-profiles-2026-08-18`.